"Ask {org name}" is the sidebar project a member opens to start using Claude enterprise search on a Team or Enterprise plan, once an Owner has completed the initial setup. The first visit brings a guided onboarding flow for connecting recommended services. The user authenticates with whichever services they want to search, such as Slack, Google and Microsoft 365, and can then ask Claude about the organization's knowledge. Search results become more comprehensive as more connectors are enabled.